**Session delete: what goes, what stays**

The API's session delete in self-hosted Claude Managed Agents takes the session and its history out of your database. The server retains the session's ID, and it can refuse the request while the session is running. Copies held elsewhere are untouched, including database backups, exported logs and traces, and anything that the agent wrote to a memory store. On Kubernetes, the session's `/workspace` volume can also remain afterward.